An OAuth client secret should not be sent on to another address through a redirect. This applies when a Rust application uses the `oauth2` crate to obtain tokens for the beta Anthropic Rust SDK's `credentials()` method, which accepts an async token-fetching function. The safeguard is to build the HTTP client for the token request with `.redirect(redirect::Policy::none())`. Below, `oauth` is the `oauth2` client that holds the secret:

```rust
let http = reqwest::Client::builder()
    .redirect(redirect::Policy::none())
    .build()?;
let request = oauth.exchange_client_credentials();
let token = request.request_async(&http).await?;
```